**Primary endpoint (NIH/FDA clinical protocol template)**

A primary endpoint, in the NIH/FDA clinical protocol template of the clinical-trial-protocol skill in Anthropic's anthropics/healthcare repository, is the basis for concluding that a study met its objective (e.g., "the study wins"). An endpoint is a specific measurement or observation used to assess the effect of the study intervention. The template says the primary endpoint should be clearly specified, and its importance and role in the analysis and interpretation of study results should be defined. It adds that Phase 2 and 3 trials often include primary objectives, and therefore primary endpoints, to demonstrate effectiveness.